**Worked Example: An Invoice-Conversion Skill Built for the Claude API**

A finance team wants an Agent Skill, a package of instructions and optional scripts that Claude uses automatically when relevant, to convert invoice totals into euros. It will run through the Messages API on the Claude API. The first draft has the script fetch today's rates from a web service and install a currency library when it starts.

**Step 1: Name the target surface.** What a Skill can do at runtime depends on where it is used. claude.ai, the Claude API and Claude Code differ in network access, and the Claude API and Claude Code treat package installation differently. This Skill has to fit the Claude API's rules.

**Step 2: Remove the web call.** Skills on the Claude API cannot reach the internet or call external APIs. The team rewrites the instructions to use rates given in the request.

```markdown
---
name: invoice-converter
description: Converts invoice totals to euros. Use when a request supplies invoices and exchange rates.
---

# Invoice Converter

## Instructions
Use only the exchange rates given in the request. Do not fetch rates online.
```

**Step 3: Remove the install step.** Nothing can be installed during execution on the Claude API. The team checks the code execution tool documentation, which lists the pre-installed packages, and limits the script to those.

**Step 4: Wire up the request.** The Skill goes in `container.skills`, identified by its `type` and `skill_id` (placeholders shown):

```json
{
  "container": {
    "skills": [
      { "type": "<skill type>", "skill_id": "<skill id>" }
    ]
  }
}
```

This fragment is not enough alone. The request must also include the code execution tool, since its container is where the Skill runs.